The e-commerce director at a toy retailer has a date circled on her calendar: code freeze, the point after which her site takes no more changes ahead of the holiday rush. She wants to know whether a shopping assistant could launch before then or must wait another year.

Anthropic's Claude for commerce page pitches its open commerce agent blueprint at this deadline, under the heading "Holiday revenue this year, not next." It says companies can speed up production with an easy setup and go live before code freeze, capturing the year's holiday traffic in weeks. The route starts with forking the repo and making three choices. The first is agent type, consumer or merchant. The second is industry, and retail is one of four that ship with the repository. The third is how to build, with the Messages API, Claude Agent SDK, or Claude Managed Agents. The timeline is Anthropic's claim.